**Fitting a lab data converter to in-house formats and schemas**

Proprietary instrument formats and internal data standards can be supported by extending the code in `scripts/`. Company-specific schemas and ontology mappings go into the files under `references/`. Where schemas are defined in another system, for example a LIMS (laboratory information management system), a data catalog or a schema registry, an MCP server can connect to it. These three routes are the customization options offered by the `instrument-data-to-allotrope` skill, part of the bio-research plugin in Anthropic's anthropics/knowledge-work-plugins repository.